**Opaque tokens that the server never keeps**

A fashion retailer's styling agent runs on a self-hosted Claude Managed Agents server and reaches its model gateway through the `oauth_exchange` supplier, which obtains short-lived tokens from an OAuth token endpoint. Conversations succeed, but the endpoint's logs show a fresh token request before each model call, even within one session.

The endpoint issues tokens with no stated lifetime. When its reply has no `expires_in` and the token also has no `exp` claim, the server sends the token to the gateway but doesn't store it. It then asks for another token on every model call. Turns keep working, so the extra requests are easy to overlook.

Both pieces of information have to be missing for this behavior to occur. To end it, configure the token endpoint to include `expires_in` in its reply, or have it issue tokens that carry an `exp` claim.